**Two travel apps, one trip**

Lena, a graduate student planning a week in Lisbon, has linked both Booking.com and TripAdvisor to Claude. She prefers one or the other depending on the trip, and she suspects that a general request like "help me plan this" will be routed to whichever app Claude happens to favor.

That isn't how Claude treats connected apps, the outside apps a person has linked to it. When more than one of them can handle a request, Claude shows the options and leaves the choice to the person. Lena asks for help planning the trip, Claude presents both Booking.com and TripAdvisor, and she picks. Claude then proceeds with the app she selected. It doesn't silently default to one over the other, so Lena has no need to name her preferred app up front.